`ackReaction` is the key in the Telegram plugin's `access.json` that sets the emoji with which the Claude Code bot reacts to inbound messages on receipt. The value has to come from Telegram's fixed whitelist of reaction emoji, 👀 being one of them; anything outside the whitelist is silently ignored. An empty string disables the acknowledgement reaction.

```jsonc
"ackReaction": "👀"
```